**`limit` on List Tunnels**

`limit` is an optional numeric query parameter of List Tunnels (`GET /v1/tunnels`) in the Claude API's Tunnels API. It sets the maximum number of tunnels returned per page. The default is 20 and the highest allowed value is 1000. The Tunnels API is in research preview, requires the `anthropic-beta: mcp-tunnels-2026-06-22` header, and may change without a deprecation period.

```
GET /v1/tunnels?limit=100
```